**`inferenceModelPricingEnabled` in Claude Desktop on 3P**

`inferenceModelPricingEnabled`, labeled "Show estimated cost", is a boolean managed-configuration key for Claude Desktop on 3P (third-party), available since version 1.37937.0. It shows an estimated cost in USD on the Usage page. The estimate uses Anthropic list price unless a multiplier or per-model rates are set. Two other keys make those adjustments, `inferenceModelPricingMultiplier` and `inferenceModelPricing`, and the app ignores both while `inferenceModelPricingEnabled` is off.

```json
{"inferenceModelPricingEnabled": true}
```